An IT administrator at a machine shop is asked to let a Claude workflow run every night with nobody watching. She asks why this one needs no human sign-off, and whether the plant's other workflows could go on a timer too.

In the Claude for Manufacturing plugin, morning-plant-pulse is the only scheduled chain and the only one with no approval gate. The skill calls these the same fact: it reads data, produces a page, and writes to no system of record. The dashboard it publishes lives in the user's own Claude artifact store, which is not a system of record either.

The skill says this is precisely why it is safe to run unattended, and why no other chain in the build should ever be scheduled. Her second question therefore has a clear answer: only the morning pulse goes on a schedule.